A developer at a tutoring company has his Windows app joining Zoom meetings, and he wonders what it should do first, the moment it is inside a meeting, before it tries to split students into groups.

The breakout room workflow in the partner-built Zoom plugin for Claude (repository anthropics/knowledge-work-plugins), written for the Zoom Windows Meeting SDK, answers with a short handler:

```cpp
void OnInMeeting() {
    // Set up listener first
    SetupBreakoutRoomListener();
    
    // Wait for role callbacks...
}
```

`OnInMeeting()` calls `SetupBreakoutRoomListener()` before anything else and then waits. The order follows from how breakout rooms are controlled: through roles such as Creator, Admin, Data and Attendee, whose interface pointers arrive in role assignment callbacks like `onHasCreatorRightsNotification`. Creating or joining rooms happens later, in handlers that receive those pointers, such as `OnCreatorRoleReceived` and `OnAttendeeRoleReceived`.